Importing `MessageCreateParams` and `Message` gives a Java program the request and response types for the Claude API, yet it provides no client to make the call. The Java SDK separates the two concerns. Everything under `com.anthropic.models` is apart from the client code, which has its own prefixes, `com.anthropic.client` / `com.anthropic.client.okhttp`. The types to look for under those prefixes are `AnthropicOkHttpClient` and `AnthropicClient`.